A museum is retiring its old ticketing vendor. The systems developer wants to delete the vendor's login from Claude's setup and also update the instructions that mention it. The instruction update comes back as a `400`, and he assumes that the deletion is blocked too.

The code he received from the Claude Tag API (beta, only for Claude Enterprise organizations) is `bundle_attachment_not_supported`. It means that the Bundle, which holds instructions, repositories, plugins, credentials, and domain entries, has an attachment that the API doesn't support editing. The refusal covers even a request that would change nothing. Credential deletion is the exception: he can still delete this Bundle's credentials with the API. The work therefore splits in two. The vendor credential can be removed from his script, while the instruction edit and any other change are made in claude.ai.